Trend analysis depends on the user supplying more than one period of data, and industry benchmark comparisons are included only when available. Alongside those two conditional items, the results contain the calculated ratios with their values, interpretation and insights, and an Excel report with formatted results. This is the output described for analyzing-financial-statements, the custom financial ratio skill for Claude in Anthropic's claude-cookbooks GitHub repository.